Setting one override and dropping another can happen in the same Python call. The code below gives a workspace 2,000 requests per minute on the Claude Opus 5.5 group (shared with Claude Opus 5.6) and removes its input tokens per minute override, then prints the remaining overrides. The rate limit ID, which differs among organizations, comes first and unnamed. The method is `client.organization.workspaces.rate_limits.update`, part of Claude's Rate Limits API in the Admin API and unavailable on Claude Platform on AWS.

```python
client = anthropic.Anthropic()

changes = [
    {"type": "requests_per_minute", "value": 2000},
    {"type": "input_tokens_per_minute", "value": None},
]
entry = client.organization.workspaces.rate_limits.update(
    "rlt_01NwFawrTvAijwqn8AjKVBPS",
    workspace_id="wrkspc_01JwQvzr7rXLA5AGx3HKfFUJ",
    limits=changes,
)
for limit in entry.limits:
    print(f"{limit.type}: {limit.value}")
```